An organization's effective settings are available through a single GET request in the Claude Compliance API. The caller places the organization in the `{organization_id}` path parameter and requests the `settings` path under it:

```
GET /v1/compliance/organizations/{organization_id}/settings
```

In Anthropic's API reference this operation appears as "Get effective organization settings".